So that requests for an SDK embed or custom video never fall back to REST, the Zoom plugin's example `zoom-general` router (knowledge-work-plugins repository) handles them first as a hard guardrail. A custom meeting UI signal goes to `zoom-meeting-sdk-web-component-view`. Otherwise, a meeting embed without custom video goes to `zoom-meeting-sdk-web`, a meeting embed with custom video goes to `zoom-meeting-sdk`, and custom video without a meeting embed goes to `zoom-video-sdk-web`. These checks open the function `pickPrimarySkill`, starting with this line:

```ts
if (s.meetingCustomUi) return 'zoom-meeting-sdk-web-component-view';
```